**Q: I put hooks in my skill's YAML frontmatter in Claude Code, invoked the skill, and nothing fired. Where do I even start?**

Run `/hooks` in the same session, after you or Claude have invoked the skill. Skill hooks don't run before that invocation. If `/hooks` lists the skill's hooks, they are registered, so treat it as an ordinary case of a hook not firing.

If it lists none of them, there are two likely causes. Your organization may have a plugin-only lock, which restricts hooks to plugins and managed settings, or the skill may be past the hook limit for its source. In either case the skill still runs, but without any of its frontmatter hooks. When neither explanation fits, check whether the frontmatter failed to parse.